`~~marketing analytics` is the placeholder for the Marketing analytics category in the marketing plugin of anthropics/knowledge-work-plugins, Anthropic's GitHub repository. It refers to whatever tool the user connects in that category. Supermetrics is the MCP server that the plugin includes. Google Analytics, Mailchimp and Semrush are the other options listed, and any MCP server in the category works.